Show notes from a podcast-publishing tool read differently after an upgrade, although the developer changed only the model name, from Claude Sonnet 5.5 to Claude Sonnet 5.6. The requests never set effort, the Messages API parameter that governs how many tokens Claude spends.

Two things shifted in the move. Claude Sonnet 5.6 defaults to `medium`, one level below the `high` default of earlier Sonnet models that support effort. Its levels are also calibrated differently from those of Claude Sonnet 5.5, so copying an old level name over is no guarantee of the old behavior.

The remedy is to retest. Set the level explicitly, begin at `medium`, and compare other levels on real episodes:

```python
client = anthropic.Anthropic()

response = client.messages.create(
    model="claude-sonnet-5-6",
    max_tokens=4096,
    messages=[{"role": "user", "content": "Write show notes for this transcript: ..."}],
    output_config={"effort": "medium"},
)
```

The example uses the Python SDK.